**Server-side compaction leaves the local messages array unchanged**

Server-side compaction (beta) on the Claude API replaces pre-compaction content on the server's side only. The client's local messages array still holds the full history. Anthropic's May 13, 2026 computer and browser use guidance warns of two consequences of resending that history on every later turn. The developer pays for tokens the server no longer needs. A rolling-buffer pruner, which swaps older screenshots for placeholders, also ends up working on a different message slice than the server sees, and that can break the cache-stable prefix.